`migrate.database.url` (Kubernetes server values file) and `store.migrate_database_url` (Docker Compose) give the database migration of self-hosted Claude Managed Agents its connection. When upgrading from 0.17.0 or earlier, a migration that connects through a pooler in transaction mode needs a direct connection set there. A second check applies to the same upgrades: if you set `store.control_database_url` or `store.listen_database_url`, it must point at the same database as `store.database_url`. Breaking either rule makes the migration or the server fail.